What a Claude Managed Agents (beta) agent runs through `bash` on a self-hosted worker host can be swayed by text from an MCP server. Tool names, descriptions, and results from that server reach the model's context and count as untrusted input. Two precautions follow when wrapping an MCP server as custom tools: limit wrapping to servers that you run or trust, and leave undeclared any tool the agent is not meant to use.